**Q: I'm writing my first Claude Code plugin and it needs to save some state. Is there a spot that survives updates? And what happens to it when someone removes the plugin?**

Use the plugin's persistent directory, which `${CLAUDE_PLUGIN_DATA}` points at. It lives at `data/<plugin-id>/` under the plugins root (`~/.claude/plugins` unless `CLAUDE_CODE_PLUGIN_CACHE_DIR` is set) and is named from the plugin ID. Claude Code creates it on first use and keeps it across updates. `${CLAUDE_PLUGIN_ROOT}`, by contrast, has a path that changes with every version.

Uninstalling is different. By default, Claude Code deletes the directory when you uninstall the plugin's only remaining installation. There are cases where it's kept, and uninstalling with `--keep-data` is one of them.